**Q: Implementing part of MCP, I hit wording in the spec that seems ambiguous. Since the SDK Working Group builds the SDKs, can't it just fix the spec?**

The MCP SDK Working Group doesn't author or own any section of the Model Context Protocol specification. Protocol changes are proposed through the SEP process and are owned by the relevant working group or by the Core Maintainers. The SDK Working Group sits downstream: it implements accepted SEPs and coordinates the timing of reference implementations with the group that originated them.

It does have a role with ambiguities. The group provides a forum where per-language SDK maintainers share implementation experience and surface specification ambiguities back to the Core Maintainers.